**To smoke-test my new Claude Managed Agents webhook endpoint I poked a few resources, and nothing arrived. Before I blame my firewall, are some actions just silent?**

Yes, several are:

- An agent update that creates no new version sends no `agent.updated`.
- An environment update with no changed field sends no `environment.updated`.
- Archiving an environment or a memory store that is already archived emits nothing.
- A manual deployment run emits no `deployment_run.*` events, which come from scheduled runs only.

For a valid test, change a real field on an environment or publish a new agent version. Confirm first that the endpoint is subscribed to that type under Manage -> Webhooks in the Console, since events emitted before you subscribe are never backfilled.